`drawParticipant` and `drawImage` are the key Zoom Layers API methods for four layout patterns in the Immersive Experiences guide of the Zoom plugin for Claude. The podcast layout shows 2-3 hosts with a custom background. The talk show has a large host plus a row of guests. The classroom makes the teacher prominent and shows student thumbnails. The branded meeting combines a company background with participant positions. None of the four lists any other key API.